Quantitative success metrics are the numbers used to judge whether a model such as Claude meets its goals on a task. A reference answer in the evaluation set of the July 2024 Claude Cookbook guide "Retrieval augmented generation" lists F1 score, accuracy, precision and recall among them. It also states where the target for each metric should come from: industry benchmarks, prior experiments, AI research or expert knowledge.